A graduate student finds that his structure-prediction jobs are slow and has heard that faster builds of common modelling tools exist. He wants to know where they are and whether anyone keeps them up to date.

Anthropic's September 2026 research post on biomolecular modeling links to a public release of accelerated builds at `github.com/anthropics/uplifting-biomolecular-modeling`. The release contains one kit per tool, 36 in all.

On upkeep, Anthropic's Binder Gauntlet guide, in the `anthropics/life-sciences` repository, is direct. The release dates from 17 September 2026, is published as-is and is not maintained, and it had not changed by 27 October 2026. If he uses it for a Binder Gauntlet run, the guide tells him to record the builds he uses in his run notes.